**`inputSchema`**

`inputSchema` is the field in a `server.registerTool()` config that defines a tool's arguments in the TypeScript MCP (Model Context Protocol) SDK 2.0.0 or higher. Its value is a zod object, which can both constrain and describe each argument. The `get_alerts` tool of the example weather server takes one argument, `state`, a string of length 2:

```typescript
inputSchema: z.object({
  state: z
    .string()
    .length(2)
    .describe("Two-letter US state code (e.g. CA, NY)"),
}),
```